A one-off summary ends once it is written, while research continues: a hypothesis becomes an executable plan, scientific tools are run, and the analysis is updated again and again. AI scientists and AI agents for science that do this ongoing work alongside researchers are built in the ToolUniverse ecosystem. Users of the Claude Desktop App can bring it to Claude by installing the ToolUniverse desktop extension.